Showing the advisor's words in a log or dashboard depends on which model gives the guidance in Claude Managed Agents (beta; advisor models aren't on Amazon Bedrock). With `claude-opus-5-6` in the `advisor` setting, all that reaches the client is the placeholder `[{"type": "redacted"}]`. Readable text on the event stream needs a model whose results are plaintext. First check that your agent's model can pair with one, since certain agent models work only with advisors that redact. One plaintext option is Claude Opus 4.8.